**Q: I noticed an `@` followed by a file path in a teammate's `ant` command. What does that syntax do, and where is it allowed?**

That is the `@path` form of the Anthropic CLI (`ant`), and it inlines the contents of the named file into the Claude API request. It applies in two places. The first is a request body passed on stdin, such as the YAML that `ant` accepts in place of hand-written JSON. The second is a structured flag value. In either spot, `ant` reads the file and puts its contents into the request, so text that already lives in a file doesn't have to be pasted into the command or the YAML.